**I've always assumed a PreToolUse hook in Claude Code can only look at a tool call, never change it. Still the case?**

No, that changed with Claude Code 2.0.10 on October 8, 2025, which allowed PreToolUse hooks to modify tool inputs. If your assumption dates from before then, a few other additions in 2.0.10 may be new to you too. MCP servers could be enabled or disabled by @mentioning them or from `/mcp`. Bash mode gained tab completion for shell commands. Pressing Ctrl-G opened your prompt for editing in the text editor configured on your system. The release also included a rewritten terminal renderer.